Can the old certificate authority (CA) or tokens go into the replacement after an MCP tunnel in Claude Enterprise is compromised? They can't. An intruder with the connect token and a certificate's private key can run a proxy that Anthropic trusts and read your requests. The old install's stored credentials get deleted for a specific purpose, which is to keep a later install from using that CA again. When the Owner and the engineer set up the new tunnel, they use new tokens and a new CA.